**Does the status code alone decide retries in the Anthropic Go SDK?**

*I've been reasoning that a 5xx from `client.Messages.New()` always gets retried, because the status is all the client looks at. Is that right?*

A response header can overrule the status. For most methods in the Anthropic Go SDK, including `client.Messages.New()`, the client looks for `x-should-retry`, whose value is `true` or `false`. When the header is there, it settles whether to retry. A 5xx response with `x-should-retry: false` therefore isn't retried, although 5xx errors normally are.

Some create methods, such as `client.Beta.Agents.New()`, are stricter. They retry only on a 429 or a failure to connect, and they return any other error without retrying, even when the response says `x-should-retry: true`.